A malformed organization identifier and an unreachable organization fail differently in the beta Claude Connectors API for Claude Enterprise. Text that is not a UUID and not an `org_`-prefixed ID gets a 400. A 404 covers three situations: the target is not a child of the key's parent, the target lacks the Connectors API, or a key restricted to its own organization named another one. These rules govern `organization_id` on the List Connector RBAC Roles endpoint.